**Writing a standing instruction that keeps a coding agent on current Claude Platform docs**

A short paragraph in a project's agent instructions can tell a Claude Code session how to verify Claude API details before it edits code. Here is one such paragraph, followed by the reason for each part.

```text
Before changing a Claude API model, parameter or default, check the live docs.
Use the Claude Platform docs MCP server if its tools are in this session
(for example mcp__claude-platform-docs__search_docs).
If they are missing, or a call fails, use a web fetch tool or curl.
For recent changes read
https://platform.claude.com/docs/en/release-notes/overview.md
```

**Why the MCP server is named first.** Of the two ways an agent can read live Claude Platform documentation, the docs MCP server is the recommended one. Its tools are `search_docs`, `get_doc`, `get_navigation` and `get_api_endpoint`, four in total.

**Why the example name is spelled out.** Claude Code shows an MCP tool under a longer name that opens with `mcp__` and continues with the server name. Giving `mcp__claude-platform-docs__search_docs` as a sample lets the agent recognize the form.

**Why the fallback has two triggers.** Fetching the docs URL directly is for a session that lacks the server's tools and equally for a session in which a call to one of them fails. An instruction that mentioned only the first case would leave the agent without a route in the second.

**Why the Release Notes are linked.** They are the dated record of models, features, parameters and defaults that were added or changed on Claude Platform, which matches the kinds of edit that the first line of the instruction guards.